Before planning any deployment that connects private Model Context Protocol (MCP) servers to claude.ai, check two preconditions: the organization has the Claude Enterprise plan, and its compliance configuration is not one that rules tunnels out. Then send the Anthropic account team the organization ID shown in **Organization settings > Organization and access**. No other path exists, since members, Owners included, have no claude.ai control for it. Anthropic itself turns on MCP tunnels, separately for each organization.